**`CLAUDE_CODE_TRANSCRIPT_LOCAL_GC` in Claude Code**

`CLAUDE_CODE_TRANSCRIPT_LOCAL_GC`, set to `1`, limits the growth of the transcript file in a long `-p` (non-interactive) or Agent SDK session. It requires Claude Code v2.1.287 or later. After each compaction, once the file exceeds 5 MB, Claude Code removes the history from before that compaction. On v2.1.296 or later, the file is left alone if removal would shrink it by less than 10%. A resumed session restores the same conversation, trimmed or not. A settings `env` block can't turn this on, so set it in the environment that starts Claude Code:

```bash
export CLAUDE_CODE_TRANSCRIPT_LOCAL_GC="1"
```